**Comparison: two Propper skills that read contracts**

The Propper plugin for Claude supports e-signature agreements, and the skills listed for it include `agreement-starter-pack`, `agreement-workflows`, `build-gen-template`, `compare-contract-versions`, `embed-signing-in-your-app` and `extract-contract-dates`. Two of these, `compare-contract-versions` and `extract-contract-dates`, examine existing agreement text and report on it. They differ in what they take in and what they return.

| | `compare-contract-versions` | `extract-contract-dates` |
|---|---|---|
| Input | Two versions of the same agreement | One agreement |
| Question answered | What changed between the versions? | Which dates, deadlines and notice windows does it contain? |
| Output | A report of exactly what changed | A dated list |
| Items covered include | Clauses added, removed or reworded; altered amounts, dates and party names; renumbered sections | Effective date; term and expiry; auto-renewal with the notice deadline that precedes it |

Dates appear in both columns, in different roles. For `compare-contract-versions`, a date is reported when it was altered from one version to the other, alongside altered amounts and party names. For `extract-contract-dates`, every date in the agreement is pulled out, and no second version is involved.

Someone holding an earlier draft and a revised draft of one contract has the input for the comparison skill. Someone holding a single contract who wants to know when it expires, or when notice is due ahead of an auto-renewal, has the input for the extraction skill.